"If software does the first pass, whose standards does it apply, and who signs off?" A legal operations manager at a logistics company puts this question to his team before they automate any routine work.

The Legal plugin for Claude addresses both halves. It automates five kinds of work: contract review, NDA (non-disclosure agreement) triage, compliance workflows, legal briefings and templated responses. All five are configurable to the organization's playbook and risk tolerances, so the standards applied are the company's own. The playbook is the set of standard positions, acceptable ranges and escalation triggers that the team defines in a local settings file.

On sign-off, the plugin's marketplace listing is direct: "All outputs should be reviewed by licensed attorneys." The manager therefore writes the company's positions into the playbook and keeps an attorney review step after every output.